**Comparing the Taokeh Connector's Tools: What Is Listed and What Is Absent**

Taokeh is accounting software for Malaysian small businesses, handling payroll, SST, stock, invoicing and double-entry books. Its connector in the Claude marketplace supplies Claude with a set of named tools. The names below sort into two groups, and a third group describes actions for which no tool exists.

**Tools named without a `create_` prefix** include `cash_position`, `cash_forecast`, `balance_sheet`, `business_snapshot`, `channel_summary`, `counter_day`, `asset_register`, `ar_aging`, `ap_aging`, `bank_review_queue`, `bank_reconciliation_status` and `bank_reconciliation_report`.

**Draft-creating tools** have names that begin with `create_` and end with `_draft`. They include:
- `create_bill_draft`, `create_credit_note_draft` and `create_debit_note_draft`
- `create_customer_refund_draft`, `create_contact_draft` and `create_contra_draft`
- `create_bank_account_draft` and `create_bank_clearing_draft`
- `create_asset_draft` and `create_asset_disposal_draft`
- `create_delivery_order_draft` and `create_delivery_order_invoice_draft`

**Actions with no tool.** Four kinds of action are missing from the Taokeh connector altogether. Posting to the ledger has no tool. Changing a document that has already been posted has none either. The connector also offers no tool for deleting anything and no tool for sending an email. A user who wants an entry posted therefore has a person approve the draft in Taokeh.